Application Default Credentials (ADC) sources for Claude Models on Google Cloud (Anthropic managed) vary with where the code runs. For local development, sign in with gcloud. On Google Cloud, for example on Compute Engine, GKE, or Cloud Run, the SDK client automatically uses the service account attached to the workload. The first command below is the local sign-in, and the second checks that ADC is working:

```bash
gcloud auth application-default login
gcloud auth application-default print-access-token
```